**I've shipped RAG on other stacks and always invented my own `[1]`, `[2]` markers for vector-store hits. Same drill with Claude?**

You can skip the homemade markers. The Claude API has search results, a first-class kind of content block meant for passing in what a retrieval-augmented generation (RAG) pipeline retrieved, and citation support is built into it. Retrieved hits go to Claude as search result blocks instead of as text labeled by hand.

Search results are separate from the three `document` types that also support citations: plain text, PDF and custom content. Use a document block when you are supplying a text file, a PDF or your own list of chunks, and look to search results when the material is the output of a retrieval step.